Seeing no API credits offer on claude.ai has a few possible explanations. The subscription may be under seven days old, or the rollout, which was spread over a few days, may not have reached the account. The plan may not be Max, Ultra, or Team, or the person may lack a required role, such as Owner or Primary Owner on a Team plan. Anyone who believes they are eligible after these checks should contact support about the monthly API credits for the Claude Platform.